**Do we lose Agent Skills if we run Claude through AWS or Google Cloud?**

*I was told Skills are limited to Anthropic's direct API. We're comparing cloud options and want both plain message calls and Managed Agents.*

Skills aren't limited to the direct API. Agent Skills, which package instructions and resources that Claude loads when relevant, have the same availability on three platforms: the Claude API, Claude Platform on AWS and Claude Models on Google Cloud (Anthropic managed). On each of them, Skills are available through the Messages API and through Managed Agents, for all models. Note the exact offering names when comparing. Microsoft Foundry has its own terms: Skills are available there through the Messages API, on Hosted on Anthropic deployments only.